Getting a rep or a whole sales team started with Zapier involves connecting three things: the CRM (customer relationship management system), the phone and the calendar. With those connected, today's leads or bookings are shown. The CRMs named for this step are Close, Pipedrive, HubSpot, Salesforce and Follow Up Boss. The Claude marketplace plugin Zapier for Sales assigns the job to its sales-setup component.